**Q: Agent reads lots of PDFs. What does self-hosted Claude Managed Agents do once the messages for a single model call get too large?**

The server tries to shrink them: it drops images and PDFs, and then it summarizes. If the messages still exceed the limit after both steps, the session ends permanently. The limit is `limits.max_model_request_bytes` (environment variable `CMA_LIMITS__MAX_MODEL_REQUEST_BYTES`), the most bytes of messages that one model call can hold. Its default is `67108864`, which is 64 MiB. A higher value is appropriate only if you use a model gateway that accepts larger calls. Whichever direction you change it, don't go below 1 MiB.